Code that measures queue wait time for self-hosted Claude Managed Agents (beta) must handle the case where no item is queued. Go sees an empty string `""`, Java sees `Optional.empty()`, Ruby sees `nil`, Python and Rust see `None`, and the JSON response has `null`. Otherwise the value is the timestamp of the oldest remaining item, unclaimed or claimed but unacknowledged. The work queue stats field is `oldest_queued_at`, written `oldestQueuedAt` in Java and PHP and `OldestQueuedAt` in C# and Go.